**Collections, canvases, share actions and monitor lists on Windows**

When the Zoom Video SDK for Windows returns a list, such as all remote users, it uses a vector collection utility class named `IVideoSDKVector`. For example, the session method `getRemoteUsers()` returns `IVideoSDKVector<IZoomVideoSDKUser*>*`. The canvas for video and share is `IZoomVideoSDKCanvas`, a share action is represented by `IZoomVideoSDKShareAction`, and building a monitor list is the job of `IMonitorListBuilder`. These descriptions follow the Zoom plugin's Windows API reference in Anthropic's knowledge-work-plugins repository.